Section 8.3.7, Reporting Events to Participants, belongs to the clinical protocol template in Anthropic's clinical-trial-protocol skill. It asks protocol writers to describe how participants will be informed about adverse events (AEs), serious adverse events (SAEs) and study-related results, on an individual or aggregate level. Plans for detecting and managing incidental findings associated with study procedures are also requested there. Writers include content under 8.3.7 if it applies to the trial and otherwise note it as not applicable.